# The Vendored Partial JSON Parser in the Anthropic SDK for TypeScript

The Anthropic SDK for TypeScript, published on npm as `@anthropic-ai/sdk`, gives server-side TypeScript and JavaScript applications access to the Claude API. Its repository, `anthropics/anthropic-sdk-typescript`, contains a partial JSON parser in the directory `src/_vendor/partial-json-parser`. The code is vendored, which means that it was copied into the repository from another project. Its origin is the npm package `partial-json-parser`. The SDK's copy was updated to use TypeScript, and it carries local changes to the file `parser.ts`.

One of those changes draws a line between truncated JSON and text that is not truncated JSON. Truncated JSON is JSON whose text ends before the document is complete. Text in the second category is not repaired, and the parser places two kinds of input there. The first is an unknown word or character that appears outside a string, and a backslash outside a string counts as such a character. The second is a closing bracket that does not match the innermost open bracket, meaning the one opened most recently and not yet closed.

Three functions in `parser.ts` carry out this refusal. When the text is not truncated JSON, `tokenize` and `unstrip` return `null` for it. The function `partialParse` then hands the original text, not a repaired version, to `JSON.parse`, and `JSON.parse` throws. The outcome for a stray backslash outside a string or a mismatched closing bracket is therefore an exception from `JSON.parse`, raised on the text as it was given.